A developer may want content removed from the context of a Claude API conversation according to thresholds. The platform supports this and adds a setting for the minimum to clear. Removing content this way affects the prompt cache. The feature that performs this threshold-based clearing is known as context editing.